**Q: What do `make pki` and `make gateway-up` do in openshell-policy? Which port?**

These are two of the steps for running the NVIDIA OpenShell gateway in Docker in the openshell-policy quickstart, part of Anthropic's claude-quickstarts repository. `make pki` creates the gateway's CA (certificate authority), its server and client certificates, and a JWT key. The gateway requires mTLS, in which both sides present certificates. `make gateway-up` then starts the gateway on 127.0.0.1:18670 and registers it for the OpenShell CLI. With Docker Desktop, that address is the loopback of the Linux VM, a network that nothing on the Mac itself can reach. Both targets run on the machine itself, without the `scripts/ops` prefix that sends commands into the ops container.